Mitochondrial content (MT%) is the percentage of a cell's counts that come from mitochondrial genes. According to the scverse quality control guidelines in the single-cell-rna-qc skill of Anthropic's bio-research plugin, a high MT% indicates cell stress, apoptosis or lysed cells. The typical range is under 5% for most tissues and up to 10-15% for metabolically active cells. Context matters when reading the value, because some cell types, including cardiomyocytes and neurons, naturally carry higher mitochondrial content.